A script for a community theater's rehearsal planner has two blanks to fill. The volunteer developer knows her agent's ID. The second value says where the agent's tools will run, and she never created anything of that kind.

On a self-hosted Claude Managed Agents server, every session needs both an agent ID and an environment ID. Which environment she has depends on how the server was set up:

* The quickstart stack creates one named `compose-sandbox`.
* The Helm charts create one named `default`.
* With her own workers, the ID is the one that the admin CLI printed.

Those first two are names, and the session needs the ID. In a terminal where `ANTHROPIC_BASE_URL` and `ANTHROPIC_API_KEY` point at her server, this command prints each environment's name and ID:

```bash
ant beta:environments list
```